# Why a refusal can outlast server-side fallback

Setting `fallbacks` reduces to a simple idea: when a safety classifier refuses a request, the Claude API tries another model. The feature is in beta (`server-side-fallback-2026-07-01`), and a refusal can still come back. The causes differ in where they originate, and `stop_details` and `usage.iterations` are the fields to read when sorting them out.

The content of the request is the first suspect. Most often a fallback model did run, which a `fallback_message` entry shows, and it declined like the first model. Rephrasing the request is the fix. The refusal's category can also end the matter, because some categories are excluded and are never retried.

Configuration comes next. The value `"default"` relies on the category having a recommended model that the caller can access, and there might be none. If the requested model has permitted fallback models, naming them in a list is worth trying:

```json
{"fallbacks": [{"model": "<permitted model>"}]}
```

The shape of the request matters as well. On a message thread, the API might pass over a fallback model, and the way to reach that model is to send the whole conversation with no thread. Requests that carry a schema, through structured outputs or strict tool use, get no fallback in certain cases.

Timing is the last factor. In a stream, a refusal that lands while a tool-use block is open isn't retried. The application sends the request again itself and redeems the fallback credit.